A bigger monthly spend cap or a higher usage tier has no field of its own when a Claude Platform on AWS admin fills in the Claude Console's **Request higher limits** form. **Expected monthly spend** only records an estimate, as a whole number of US dollars such as 8000. The actual ask for a tier or cap is written out next to the use case, together with token numbers for any model that differs from the rest, under **What are you building, and why do you need higher limits?**.